**Q: I'm new to equity research, and I'd assumed that valuing a company against its public peers was seen as the most rigorous approach. Does Anthropic's initiating-coverage skill take that view?**

No. The valuation reference for the initiating-coverage skill, part of the equity-research plugin in Anthropic's financial-services GitHub repository, gives that standing to Discounted Cash Flow (DCF) analysis. DCF values a company on the present value of the cash flows it is projected to generate in the future. The reference says this is considered the most theoretically sound valuation method, and its reason is that DCF rests on fundamental value creation. Peer-based valuation, which the document calls trading comparables, is described differently, as reflecting current market sentiment and relative valuation.